Turn 1 of a standard Claude API chat has one user message as input, turn 2 has two user messages and one text response, and turn 3 has three user messages and two text responses. Starting from 0 tokens, the total only rises, since nothing from previous turns is dropped. If the context window limit is reached while Claude is responding, that turn's output is cut off. This pattern is called progressive token accumulation.